**Q: Fax.Plus plugin for Claude: which tools deal with faxes and files? Exact names, please.**

Fax.Plus, the cloud-based fax plugin in the Claude marketplace, lists six tools for working with faxes and two for files.

The fax tools are:

- `list-faxes`
- `get-fax`
- `get-fax-report`
- `get-fax-thumbnail`
- `delete-fax`
- `bulk-update-faxes`

The file tools are:

- `get-file`
- `get-file-page`

Every name is lowercase and hyphenated. The two tools that cover many faxes, `list-faxes` and `bulk-update-faxes`, use the plural, while the `get-` tools and `delete-fax` use the singular. The marketplace listing gives these names without parameters or per-tool descriptions. Tools with `outbox` in the name, such as `list-outbox-faxes`, are listed in addition to these eight.